**Afraid to tidy up in case it shows on the invoice**

The developer of a town library's reading-guide service has avoided listing and pruning old uploads, assuming that every call to Claude Platform adds to the bill. Stale book summaries have piled up as a result.

That caution isn't needed with the Files API. Five operations cost nothing: uploading a file, downloading one, listing files, getting a file's metadata and deleting a file. A weekly job can list the files and remove outdated ones with `DELETE /v1/files/{file_id}` at no charge, keeping in mind that a deleted file can't be recovered.

Billing begins when a Messages API request uses a file's content, which is priced as input tokens. Referencing a summary by its `file_id` avoids re-uploading it, but its content still counts as input tokens in the request.